The Backstory plugin for Claude, which connects Claude to a team's deal and account history, lists 18 tools on its Claude marketplace page. Five of them have "account" in their names:

- `account_company_news`
- `ask_sales_ai_about_account`
- `find_account`
- `get_account_status`
- `get_recent_account_activity`

The other 13 tools include ones named for opportunities and for records.